**Claude built a great little simulation in our chat, and I'd like my study group to use it, sliders and all. I also want to come back to it next week. What should I do?**

Ask Claude to turn the visual into an artifact. What you have now is an inline visual, a lighter version of Artifacts that appears in the flow of the conversation. Converting it into an artifact is the way to reopen the interactive version later or to share it. The "Copy as image" option gives only a snapshot, which suits notes or slides. Inline visuals work on claude.ai web and the desktop apps, on all plans during the beta, but not yet on mobile.